**How an MCP server learns the client's version and capabilities**

A server that follows revision 2026-07-28 of the Model Context Protocol (MCP) specification finds the protocol version and client capabilities on each individual request. It reads them from `_meta`, under `io.modelcontextprotocol/protocolVersion` and `io.modelcontextprotocol/clientCapabilities`. A version mismatch is answered with `UnsupportedProtocolVersionError`. This stateless design came from SEP-2575, which took away the handshake made up of `initialize` and `notifications/initialized`.